**The `annotations` object on an MCP resource**

`annotations` is the optional object in which a Model Context Protocol (MCP) resource carries its hints for clients, as defined in specification version 2026-07-28. It sits beside fields such as `uri`, `name`, `title` and `mimeType`. The README resource below is aimed at the user, has a priority of 0.8 and includes a modification timestamp:

```json
{
  "uri": "file:///project/README.md",
  "name": "README.md",
  "title": "Project Documentation",
  "mimeType": "text/markdown",
  "annotations": {
    "audience": ["user"],
    "priority": 0.8,
    "lastModified": "2025-01-12T15:00:58Z"
  }
}
```